Users of a podcast-hosting dashboard click the Claude login button, land on an error page, and never return to the dashboard. The callback handler logs nothing, so the developer has no error code to look at.

No redirect took place, which is why the logs are silent. In signing in with Claude (beta), a standard authorization request shows an error page with no redirect in two cases:

* **A parameter is missing or invalid.** Fix the request in the app's code.
* **A requested scope isn't allowed for the app.** Turn the scope on from the app's **Permissions** tab, or don't request it.

The developer should inspect the authorization URL that the dashboard builds and compare its scopes with the **Permissions** tab. If the request recently gained `profile`, for instance, and that scope is off, either turning it on or dropping it removes that cause.